An open-source maintainer has a Ruby tool that asks a Claude session to summarize the week's bug reports. She wants the step that sends the request to show up in her traces under a name she picked, with Anthropic's part recorded beneath it.

Wrapping the call in one of her own OpenTelemetry spans does this. A span is a record of one operation in a trace, and in Ruby she opens one with `in_span` on her tracer, passing the name and a block:

```ruby
tracer.in_span("summarize_issues") do
  # ... send the session event ...
end
```

The Anthropic Ruby SDK call goes inside the block. For sending a session event, that call is `client.beta.sessions.events.send_`, in the SDK's beta namespace. Because it runs within the block, her `summarize_issues` span contains the SDK span, and the SDK span contains the Claude API span.